**Why a TRES Finance cost basis change may not show yet**

A new costing strategy, a reevaluation, a spec-ID rule or an edited fiat value does not take effect in TRES Finance until cost basis has been calculated again. That is what the tres-cost-basis skill in the TRES Finance plugin for Claude Code says, and it is the reason Claude is asked to prompt the user about recalculating each time one of these settings changes. The skill calls this guardrail its "Recalculation reminder".